Every renewal, a junior credit analyst spends a morning downloading a borrower's filings and retyping comparable companies' figures into a spreadsheet. He wants Claude to fetch that data directly, but he scrolls through the connector list and sees no entry with the plain name he expected.

What he needs is the S&P Global connector, which appears in Claude as "S&P - Deterministic Retrieval". The connector has to be enabled before Claude can use it. Once it is on, he can ask in Claude Cowork:

```
Pull three years of financials and peer spreads from S&P Global
```

Claude then retrieves the borrower's filings, the multi-year financials and the peer spreads through the connector, and reads his underwriting workbook alongside them for the ratio analysis and policy check.